**If my service account is a developer in a workspace and I send an update making it an admin, does it end up with both roles?**

No, it ends up with only the new one. The body of the Claude API's beta Update Service Account Workspace Member request has a field named `workspace_role`, of type `BetaNoBillingWorkspaceRole`, which states the role the service account should hold in that workspace. Whatever you send there replaces the current role. An account that was `"workspace_developer"` becomes `"workspace_admin"` after this body is sent to `POST /v1/organizations/workspaces/{workspace_id}/service_accounts/{service_account_id}`:

```json
{
  "workspace_role": "workspace_admin"
}
```

The replacement applies to explicit memberships only, and the request needs an `org:admin` OAuth access token.